The instrument-data-to-allotrope skill from Anthropic's bio-research plugin includes an illustrative usage example in which a user says, "Convert this ELISA data to a CSV I can upload to our LIMS". A LIMS is a laboratory information management system. In the example, the plate reader data is parsed and a flattened CSV is generated with the columns `sample_identifier`, `well_position`, `measurement_value`, `measurement_unit`, `instrument_serial_number`, `analysis_datetime` and `assay_type`. The file is then validated against common LIMS import requirements.